The npm package `@ebi-gene-expression-group/anatomogram` supplies the illustrations in Claude Academy's example anatomy explorer prompt. The prompt names two of its files, `homo_sapiens.male.svg` and `homo_sapiens.brain.svg`, and tells Claude to embed them directly into the HTML with no fetch requests. It also instructs Claude not to generate diagrams itself, because these SVGs already contain accurate illustrations with embedded UBERON ontology IDs, the identifiers used to target individual elements.